**Marking text as a query or a document for Voyage AI**

Voyage AI can add a special prompt to the front of a text before its embedding model receives it. This happens when the caller labels the text as a `query` or a `document`. Without a label the value is `None`, the default, and the text is encoded directly as given. Anthropic's Claude Cookbooks embeddings guide documents the argument that carries the label, `input_type`:

```python
vo = voyageai.Client()
texts = ["Sample text 1", "Sample text 2"]
result = vo.embed(texts, model="voyage-2", input_type="document")
```